CallToolRequest is the message an MCP client sends in the Model Context Protocol (MCP) to have an MCP server run one specific tool. The request names the tool and supplies the arguments to use. After running it, the server returns the execution results in a CallToolResult. A GitHub MCP server, for example, receives a CallToolRequest from the client and responds with a CallToolResult.